Claude Cowork works for Alice Fong's finance tasks at Anthropic, she says, because it sees the same context she does: documents, local files, email and Slack, with Google Workspace and Slack connectors supplying cross-team context. When she comes across a document that matters, she commits it to project memory. When a decision is made in a long cross-functional thread, she has Claude pull out the conclusion and the reasoning so both are on hand the next time the topic surfaces in a board cycle.